**Design note: administrator controls added to Claude Code, May 22–28, 2026**

*Scope.* This note records four Claude Code changes relevant to an administrator who decides which MCP servers load, which plugins get suggested, and what telemetry carries.

*Cloud connectors.* Version 2.1.149 (May 22, 2026) added the enterprise managed setting `allowAllClaudeAiMcps`. It loaded claude.ai cloud MCP connectors alongside `managed-mcp.json`, so an organization could use both sources of MCP servers together.

*Plugin suggestions.* Claude Code can suggest plugins through context-aware tips. The managed setting `pluginSuggestionMarketplaces`, added in 2.1.152 (May 27, 2026), let admins allowlist the organization marketplaces whose plugins may be suggested that way.

*Metrics by entrypoint.* Also in 2.1.152, the session entrypoint became available as an OpenTelemetry metric attribute named `app.entrypoint`. The attribute was opt-in, and this environment variable turned it on:

```bash
export OTEL_METRICS_INCLUDE_ENTRYPOINT=true
```

A dashboard that groups by `app.entrypoint` therefore depends on that variable being set.

*Strict MCP configuration.* Before 2.1.153 (May 28, 2026), the `--strict-mcp-config` flag stripped inline `mcpServers` from agent definitions even when they had been passed explicitly. That release ended the stripping for definitions supplied through `--agents` or the SDK `agents` option. A launch setup that counted on the flag to remove those inline servers no longer got that result on 2.1.153. The same release made blocked subagent MCP servers surface a visible warning.

*Version floor.* All four changes were in place as of 2.1.153.